# Design note: splitting end-customer traffic for ZDR on Claude

**Context.** Our product runs on Claude, and we plan to offer zero data retention (ZDR) to our customers, which Anthropic calls end customers. This note covers the models that our ZDR terms cover.

**Two groups of requests.** Requests for those models have to be separated by eligibility:

- Eligible end customers' requests get ZDR.
- Requests from end customers who aren't eligible get standard data retention.

**Eligibility rules.** Only eligible business customers can be offered ZDR, and not every end customer qualifies. A user profile is no evidence of eligibility, so routing can't rely on a profile merely existing. For an end customer that serves Claude to customers of its own, only its internal use can go in the ZDR group.

**Where the boundary sits.** The unit of separation follows from the scope of ZDR on each platform. On Claude Platform, Claude Platform on AWS, and Claude Models on Google Cloud (Anthropic managed), ZDR attaches to a workspace, so one workspace per group is a workable layout. Amazon Bedrock applies it to an entire AWS account, and each account serving end customers is set up individually. Claude Models on Google Cloud (Google managed) can extend it across a project, and Microsoft Foundry across a subscription.

**Dependencies.**

1. An organization for end-customer traffic. Whether our own usage needs a separate organization is still to be checked.
2. User profile IDs on requests for the end customers we offer ZDR to. This involves creating user profiles, attributing requests, and then checking our traffic.
3. An admin who can accept the terms.

Items 1 and 2 don't block obtaining the terms, so that work can start while they are in progress.